# Design note: retiring or breaking an event type on an MCP server

**Context.** An MCP server implements the Events extension (SEP-3415, Final, created 2026-10-05) and offers `incident.created` over webhook, push and poll delivery. The team needs rules for what subscribers see when the type changes. The rules below come from the accepted design, and the current MCP specification governs anything revised since.

**Announcing the change.** The server declared `listChanged: true`, so it emits `notifications/events/list_changed` whenever its event types come or go at runtime, and whenever a descriptor field (`description`, `delivery`, `inputSchema`, `payloadSchema`) is altered. A schema that gains one field counts.

**Ending subscriptions.** Removing the type, or changing `inputSchema` or `payloadSchema` incompatibly under the same name, leaves existing subscriptions without a valid contract. The server SHOULD close them: push streams get `notifications/events/terminated`, and webhook subscriptions get a `terminated` envelope. A purely additive change is announced but MUST NOT terminate anything.

**Choosing the error.** Removal uses `NotFound`; an in-place change uses `Unsupported`. Their `data` values are:

```jsonc
// NotFound: the type was removed
{ "kind": "event" }

// Unsupported: changed in place ("feature" is "payloadSchema" or "inputSchema")
{ "feature": "payloadSchema", "reason": "schema_changed" }
```

**Poll clients.** With `events/poll` the server has no subscription to end. After removal, polling the old name already answers `NotFound`, so no extra work is needed. After an in-place change there is a choice. The server MAY encode a schema epoch in the opaque cursors it mints and reply to an outdated cursor with the same `Unsupported` error, which forces rediscovery. Without that, poll clients learn of the change the next time they call `events/list`.